Suppose a Claude Managed Agents (beta) deployment scheduled for Fridays at 20:00 (`"0 20 * * 5"`) is paused on a Thursday and resumed the following Monday. The Friday in between produces no catch-up session, and the next scheduled session is created on the coming Friday. Resuming always picks up at the next occurrence without backfilling, and it clears `paused_reason`. That is the behavior of `client.beta.deployments.unpause(id)`, written in the Python SDK as:

```python
client.beta.deployments.unpause(deployment.id)
```